**Error messages as part of parity**

Error text is observable behavior, so a port of toml 0.10.2's encoder that rewrites a message differs from the Python original. The rulebook-guided Translation A kept messages exact, for example:

```
"You can only dump an object to a file descriptor"
```

It had to improvise its exception mapping twice, though, since no rule covered the question. The remedy proposed was an S2 rulebook row sending encoder-side `ValueError` to JavaScript `Error` and `TypeError` to `TypeError`, with messages matching byte for byte. It appears as Amendment 8 in the run1-toml difference report in Anthropic's code-migration-kit-with-claude-code repository.